**Design note: a shared model table for a service that runs Claude Sonnet 5 on several platforms**

Our service calls Claude Sonnet 5 through the Claude API and Amazon Bedrock, so the identifiers will live in one table:

```yaml
sonnet_5:
  claude_api: claude-sonnet-5
  bedrock: anthropic.claude-sonnet-5
  bedrock_runtime: global.anthropic.claude-sonnet-5
```

*Identifiers.* The table holds strings only and makes no attempt to explain them. Anyone adding an entry should first read "Model IDs and versioning" in the Claude Platform docs (https://platform.claude.com/docs/en/about-claude/models/model-ids-and-versions), which explains how model IDs, aliases, and pinned snapshots work.

*Lifecycle.* We considered a `status` column and rejected it, because a copied value would need manual upkeep. Claude Sonnet 5 is Active (legacy): it remains available, Claude Sonnet 5.6 is the current Sonnet model, and retirement comes not sooner than June 30, 2027. The table will link to "Model deprecations" (https://platform.claude.com/docs/en/about-claude/model-deprecations). That page covers every Claude model, so the same link will serve any row we add later, whether for Claude Sonnet 5.6 or Claude Haiku 5.5. It also puts Anthropic's retirement commitments next to each model's status, which lets one visit answer both "what state is this model in?" and "what has been committed about its retirement?"

*Prices.* Rates stay out of the table too. Claude Sonnet 5 has base prices of $2 per million input tokens and $10 per million output tokens, but our nightly jobs use batch requests and our chat path uses prompt caching. The full price list on the Pricing page (https://platform.claude.com/docs/en/about-claude/pricing) includes the batch discounts and the prompt caching rates. Cache read prices differ from model to model, so each new row needs its own lookup there.